**Q: We run two things on the Claude API: a chat assistant where people watch for the reply to start, and a job that writes long summaries. Is prompt trimming worth it for both?**

It depends on which wait matters in each. For the chat assistant, the wait is for the first token. Every uncached input token adds to time to first token, so trimming the prompt is a real latency lever there.

For the summary job, the wait is for the whole task to finish. Most of that time usually goes to writing output, so a shorter prompt mostly saves cost rather than seconds. You may still want the saving, but for speed on that job look at levers such as reducing output tokens, and check any change on your eval.